**`claude-opus-5-6`: role and price**

`claude-opus-5-6` is the Claude Opus model to use by default for most tasks on the Claude API. It costs $4.00 per 1M input tokens and $20.00 per 1M output tokens, so an output token costs five times as much as an input token. A general-purpose request through the Anthropic Python SDK looks like this:

```python
response = client.messages.create(
    model="claude-opus-5-6",  # $4.00/$20.00 per 1M tokens
    max_tokens=16000,
    messages=[{"role": "user", "content": "Explain quantum computing"}]
)
```